Data that a workspace already holds remains under Anthropic's key when you attach a customer-managed encryption key (CMEK) on Claude Platform on AWS. That is why a freshly created workspace is the best place to attach your AWS KMS key. An existing workspace qualifies only if it has no key on it so far, and one workspace is ruled out entirely: the Default Workspace.